A research director reviewing a colleague's draft asks why the covered company should be valued at the same level as its rivals and not above or below them. Task 3 (Valuation Analysis) of the initiating-coverage skill in anthropics/financial-services requires an answer to that question.

The workflow tells Claude to justify any premium or discount to the peer multiple on three points: the target's revenue growth against the peer median, its EBITDA margin against the peer median, and its market position. Its quality checklist also asks that a premium or discount be justified with specific factors.

In the workflow's made-up example, the target is growing 17% against a peer median of 17%, and its EBITDA margin is 23% against a peer median of 23%. Both are marked in line, so the stated conclusion is to apply the median multiple with no adjustment.